**Q:** Before I spend a day wiring up a profiling environment, I figured I'd ask Claude.ai what kind of problem I'm facing. Is that a sensible order?

**A:** It is the order Anthropic advises. "Optimize code performance quickly," published October 6, 2025, says to start with Claude.ai, the web interface, before setting up complex profiling environments. The aim is to determine quickly whether a performance issue is algorithmic, structural, or configuration-related. You do this by pasting in short code snippets. According to the article, that initial analysis helps you decide between a quick code change and a comprehensive architectural review. Profilers keep their role, since Anthropic recommends using them together with AI tools for best results.